The `api_key` argument of `Anthropic::Client.new` in the Anthropic SDK for Ruby supplies the key that the client uses for the Claude API. Its default is the value of the `ANTHROPIC_API_KEY` environment variable, so the argument can be omitted. These two lines therefore use the same key:

```ruby
anthropic = Anthropic::Client.new(api_key: ENV["ANTHROPIC_API_KEY"])
anthropic = Anthropic::Client.new
```